Bling MCP ships with pre-built business skills, which its listing explains as ready-to-use workflows. The plugin, found in the Claude marketplace, connects a Bling ERP account to Claude through the Model Context Protocol (MCP). The workflows it offers include Daily Retail Cockpit, Stockout Radar and Financial Health diagnostics.